Lead validation and enrichment, campaign creation and brief execution, and seller enablement are the parts of a business-to-business marketing and sales funnel that Cox Communications handles with multi-agent systems it built. As of a Q&A that Anthropic dated June 25, 2026, these were "running in production now and starting to scale," in the words of Cox Head of AI Eric Pace. Every one of the systems is backed by Claude, reached through Amazon Bedrock.